When a managed MCP server takes over web fetch in Claude Desktop on 3P, a person who was given that server and has it switched off loses web fetch. Three other situations need separate cover: older versions, Claude Code running outside the app, and groups that do not receive the server. Listing `WebFetch` in `disabledBuiltinTools` is the step meant for them. Administrators should take it whenever they set `replacesBuiltinTools` on an entry in `managedMcpServers`.